**My Managed Agents client only looks for pending tool work after the session goes idle. Will that loop hold up if I use async tools?**

No. With async tools in Claude Managed Agents, a tool call can be waiting on your client while the session emits no `session.status_idle` event at all. A loop that treats idle as its only trigger can leave such a call unanswered.

The familiar pattern is that a session blocked on a `user.custom_tool_result` or a `user.tool_confirmation` goes idle, with a `stop_reason` that explains the stop. Async tools add a case where you owe a response without that signal. Have the client examine tool call events, such as `agent.custom_tool_use` and its `evaluated_permission` field, as they arrive on the stream instead of waiting for idle.